StockPilot's `forecasting` skill calls promos "the most common cause of under-ordering." When `promo_next_month=1` or the task mentions a promo, it tells the agent not to rely on the rolling mean alone, because that reflects pre-promo demand. The agent should look for a comparable promo on the same SKU in the last 12 months and use that uplift. If no such analog exists, the forecaster subagent should report a confidence well under 0.6 and set:

```
flags: ["promo_uplift_uncertain"]
```